Thinking, the reasoning a Claude model does before it answers, is always on in Claude Sonnet 5.6 (`claude-sonnet-5-6`), which shipped on December 21, 2026. Code written for Claude Sonnet 5.5 that turns thinking off can therefore break once it points at the newer model. Anthropic directed developers to work through the Claude Sonnet 5.6 migration checklist before making the switch.